A text adventure game gives Claude tools for moving, picking up items and opening doors. The engine animates one action at a time, so a reply asking for three actions at once breaks its turn logic.

Multiple calls are allowed by default. On the Claude Messages API, Claude might call several tools in one response, which is called parallel tool use, and that response holds several `tool_use` blocks, one per call. To turn it off, set `disable_parallel_tool_use: true` inside `tool_choice`, the parameter that controls tool calls:

```json
{
  "tool_choice": { "type": "auto", "disable_parallel_tool_use": true }
}
```

With the `auto` type, Claude then calls at most one tool in each response. "At most" includes zero, because `auto` leaves the decision to Claude, so the engine should also handle turns with no action. The flag belongs within `tool_choice`, next to `type`.